**Q: I saw something about Cowork dropping support for older servers next year. What exactly stops working?**

Starting January 4, 2027, the shell commands Claude runs in a Cowork task might not connect to servers with outdated encryption. Two kinds of server are affected: those that support only finite field Diffie-Hellman key exchange, and those that support only DSA keys. These commands run in a virtual machine (VM) when a Cowork task runs on your computer.

The word "only" matters, because the change concerns servers that offer nothing else. PostgreSQL clients such as `psql` are a special case: they might connect to such a server unencrypted unless you set `sslmode=require` or a stricter value.